**Q: Any concrete before-and-after number for a CircleCI customer in the Claude case study?**

Anthropic's case study on CircleCI, which covers the Claude-powered maintenance agent Chunk, gives one. For a large enterprise customer of CircleCI, analysis time dropped from 14 hours to 18 minutes. In practical terms, a team that previously waited until the following morning to learn whether a change was safe got that answer in minutes. The figure describes a single customer, which the case study does not name, and it is not presented as an average across CircleCI's customers.